**What did Circleback say it wants to build for bigger teams, and why does it think Claude fits that plan?**

Co-founder Kevin Jacyna laid out the goal in Anthropic's case study on Circleback: "We're excited to continue building an insanely good experience for larger teams where content is categorized and surfaced to the right people, at the right time." That aim is why Circleback values what it describes as Claude's nuanced understanding and reliable performance; the description is Circleback's, and the company was using Claude Haiku 3.5 and Claude Sonnet 4 at the time. The case study adds that Circleback focuses on perfecting details that make its meeting intelligence platform useful, rather than building an AI tool that impresses initially but fails to deliver lasting value.